**Running contract work against a team's own playbook**

NDAs, vendor agreements, SaaS subscriptions and renewals can be handled against one team's playbook and escalation matrix when those are kept on file. Cancel-by dates live in a renewal register; alongside it sit a deviation log, a playbook proposal queue, and a practice profile containing the side-specific playbook positions and the escalation matrix. Maintaining these is the job of commercial-legal, a plugin in Anthropic's claude-for-legal repository, according to the orientation in its cold-start-interview skill.